**I already use a link that auto-connects the MCP Inspector. Could it go one step further and open my MCP App with arguments filled in and the call made?**

Yes. The MCP Inspector web client accepts three more deep-link parameters that land on a rendered MCP App (a tool that carries UI):

```
http://127.0.0.1:6274/?serverUrl=<url>&autoConnect=<token>&openApp=<toolName>&appArgs=<base64url(JSON)>&autoOpen=<token>
```

`openApp` names the tool. `appArgs` carries its arguments as base64url-encoded JSON, merged over the tool's schema defaults. `autoOpen` fires the tool call automatically.

Note that `autoOpen` takes a token and not a boolean. Since it triggers a call, it has the same mandatory gate as `autoConnect`: its value must equal the Inspector's per-launch session token.